**What `estimated_overage_spend` and `attributed_list_price` measure.** In the Claude API's beta Get Skill Usage endpoint (`GET /v1/organizations/analytics/skills`), these amounts describe the requests or messages that involved a skill. They are not the skill's incremental cost, because the same request would still have cost something without the skill active. Both fields are addable across days, and date-range rollup mode, requested with `starting_date` and `ending_date`, returns the window's sum. The endpoint is limited to Claude Enterprise organizations and API keys with the `read:analytics` scope.